A new law on artificial intelligence has been published, and a general counsel asks his deputy two questions. How far is the company's current approach from the new law? And have the past year's assessments and supplier reviews wandered away from the written AI policy?

The `ai-governance-legal` plugin in Anthropic's Claude for Legal repository has one agent for each. The AI Reg Gap Checker diffs a new AI regulation against the user's current governance posture. The AI Policy Monitor sweeps saved AIAs (AI impact assessments), triage results and vendor reviews for AI-policy drift.

```
/ai-governance-legal:reg-gap-analysis
/ai-governance-legal:policy-monitor
```

The first looks outward at a regulation, and the second looks back over saved work. The deputy treats both results as drafts for attorney review, not legal conclusions.